An unfinished answer from a lengthy search session is not necessarily a failure on the Claude Messages API, because the API can pause a turn that uses the web search tool. How to resume depends on the request. With the beta Resumable Messages feature enabled, use the resumption token from the paused response; a continuation that enables the feature but lacks a token can get a 400 error. Otherwise, a new request containing the paused assistant message with no edits carries the turn forward. The response signals the pause this way:

```json
{"stop_reason": "pause_turn"}
```